`target` is the object in a Create Federation Rule request (Claude API, beta, `POST /v1/organizations/federation_rules`) that names the identity under which tokens minted by the rule act. Currently it is always a service account, given with two fields:

```json
"target": {
  "service_account_id": "svac_01SDCCSbTxrXDpWc1phhtcfK",
  "type": "service_account"
}
```

The account must already exist in the same organization. When the rule comes back in the response, its `target` includes a third field, `service_account_name`.